Blocked third-party cookies and leftover tokens are two reasons a claude.ai custom connector for QuickDesign can fail partway through setup. Browser extensions sometimes cause the cookie problem, so a single attempt in a private or Incognito window is worth making. A half-finished setup can leave a stale token behind, which is handled by removing the connector entry in claude.ai and adding it again. Both steps are advice from the MCP reference in the quickdesign skill.